Go code that read `last_error`, `last_error_at` or `last_success_at` straight from `delivery_health` on a beta telemetry destination has to look one level deeper, in `delivery_health.traces`, as of Anthropic Go SDK 2.24.0. Code that took `id` from a delete response needs `telemetry_destination_id` instead. Both changes came on 2026-12-16, when that release added telemetry destinations outside beta, aligned the beta resource's fields with the generally available API, and stopped the beta resource from sending a beta value by default.